# Design note: Install as app in Team and Enterprise organizations

Install as app is a beta feature of Claude Desktop that lets a user install an artifact Claude made as a desktop app. This note covers how it behaves for organizations.

## Defaults by plan

| Plan | Installing apps | Full access to the computer |
|---|---|---|
| Team | On by default | Off until an admin enables it |
| Enterprise | Off until an owner turns it on in Organization settings > Artifacts | Off along with the whole feature |

Full access is the highest permission tier. It lets an app run programs and read, change, or delete files without asking each time.

## The organization boundary

Authorship limits who can ask for full access. Claude generally doesn't allow the request if someone outside the user's organization wrote part of the app, or if Claude can't confirm its maker. For comparison, on Free, Pro, Max, and Ultra plans "outside your organization" means any user other than yourself.

## Revoking access is not instant

When a user loses access to an app, for example because its owner stops sharing it, the programs that the app started stop too. This can take up to about 20 minutes. It can take longer while Claude can't check, such as when it's offline, signed out, or using another organization.

## Special configurations at the beta launch

- **HIPAA:** Organizations with HIPAA-ready configurations can't use apps.
- **Education:** Claude for Teachers and K-12 organizations don't get full access, and installing apps may be off or unavailable as well.
- **Zero data retention (ZDR):** Where an organization has ZDR for Claude Code, users can install apps after an owner turns on both Artifacts and Install as app. Zero data retention doesn't cover those apps.